Chaining workflows, in which an application sends work to Claude as a series of smaller steps, suit large tasks whose subtasks are non-parallelizable. Non-parallelizable means that the subtasks cannot be carried out at the same time, so the chain runs them in sequence. In a social media video tool, for instance, a topic is selected first, researched next and turned into a script after that.